# Recipe: Verifying Quotes Without a Second Model Call

**Goal.** A museum's collection assistant, built on Claude Managed Agents (beta), answers visitor questions one by one and quotes catalog entries. The quotes must be real.

**What to avoid.** Adding an auditor subagent or a grading session would be an *extra pass*: a model step that checks, votes on or regenerates an answer. Subagent rosters and dynamic workflow runs exist for work with independent pieces, not for grading a finished answer. Each extra pass, whether inside the session or in the client as a re-check loop or another model call, multiplies what every answer costs, and the advice against it applies however important accuracy is.

**Step 1: equip the agent.** Supply the catalog documents and the tools that it needs, and add a `system` prompt instruction such as "Check your own work before you reply."

**Step 2: check in plain code.** A test that calls no model is acceptable. This Python function finds quotes that do not appear word for word:

```python
MAX_RETURNS = 2

def missing_quotes(quotes: list[str], catalog_text: str) -> list[str]:
    return [q for q in quotes if q not in catalog_text]
```

**Step 3: return failures sparingly.** When `missing_quotes` returns a non-empty list, send the answer back to the same session with the failing quotes. Do this a few times at most. The value of 2 for `MAX_RETURNS` is this application's own choice within that limit.

**Related option.** An advisor that the agent consults mid-turn is not an extra pass either. Whether to use one is a separate decision.